A university research coordinator is writing a short guide for graduate students who will use Claude alongside the lab's Hex workspace. She wants the guide to name exactly which actions the connection between the two exposes, so that students recognise them by name.

The Hex plugin's page in the Claude marketplace gives that list under the heading "Tools". The plugin provides four tools:

```
search_projects
create_thread
get_thread
continue_thread
```

One name refers to projects, and the other three refer to threads. The same page describes the plugin's purpose as connecting to a Hex workspace to get data insights directly in Claude, finding Hex projects, and answering questions with the Hex agent. She copies the four identifiers into her guide exactly as written, in lowercase with underscores: `search_projects`, `create_thread`, `get_thread` and `continue_thread`.